**Windsor.ai for Web Analytics: an overview**

Windsor.ai for Web Analytics is a plugin in the Claude marketplace, listed at claude.com/marketplace/plugins/windsor-ai-for-web-analytics. It lets a user ask Claude questions about a website and its organic search traffic, with the data reached through Windsor.ai. The plugin includes a connector named Windsor Web Analytics, which connects to mcp.windsor.ai.

The listing describes two main bodies of reporting. The first comes from Google Analytics 4 (GA4): sessions, users, engagement, key events and revenue, broken down by channel and by landing page. The second comes from Google Search Console: clicks, impressions, CTR (click-through rate) and position, broken down by query and by page. The breakdowns differ between the two, so a question about channels points to GA4 and a question about queries points to Search Console.

Coverage extends past those two products. The plugin also reports on referral traffic from AI assistants, on traffic drops, on Core Web Vitals, and on keyword rankings and backlinks.

The summary of the listing says that the plugin works with these services:

- GA4
- Search Console
- Google Business Profile
- Microsoft Clarity
- Bing Webmaster Tools
- Yandex Metrica
- PageSpeed

Search data is therefore not limited to Google, since Bing Webmaster Tools appears on the list, and site analytics is not limited to GA4, since Microsoft Clarity and Yandex Metrica appear as well.